**Architecture review: comments on a proposal to self-host part of Claude Managed Agents**

**Proposal:** "Our build tools live on our own machines, so we will adopt Self-hosted Claude Managed Agents."

**Comment:** That option is larger than the stated need. It means hosting the whole service yourselves: API, agent loop, storage and sandboxes. If the aim is to execute tool calls on your machines, self-hosted sandboxes do that, with Claude still running on Anthropic's side. Jobs that don't need your machines could use cloud sandboxes, the isolated Linux containers on Anthropic-managed infrastructure that run a session's tools and code.

**Proposal:** "We will write a worker from scratch to pick up sessions."

**Comment:** Check the prebuilt self-hosted workers first. They claim sessions from a self-hosted environment and carry out the tool calls. They are offered in the Python, TypeScript and Go SDKs and in the `ant` CLI.

**Proposal:** "Cross-session notes won't be possible once the sandbox is ours."

**Comment:** They remain possible. Memory stores, the text document collections that carry information from one session to the next, are downloaded into a self-hosted sandbox by your worker and synced back.

**Proposal:** "We will keep a client secret so the agent can call our OAuth-protected MCP server under its own identity."

**Comment:** A workload authorization grant removes that stored secret. It is a short-lived signed grant through which the agent calls the server as itself. Per-user credentials for third-party services are a different case and belong in vaults, where you register them a single time and refer to them by ID when creating a session.